# The Launch Watcher Agent in the Product Counsel Plugin

Anthropic's claude-for-legal GitHub repository includes a Product Counsel Plugin for in-house product legal work, and one of its components is an agent named launch-watcher, defined in `product-legal/agents/launch-watcher.md`. The agent addresses a specific problem: product counsel being blindsided when a launch shows up two days before its ship date with no legal review. It monitors a launch tracker in Jira or Linear and surfaces upcoming launches that likely need a lawyer's attention.

The agent's instructions begin with configuration. It reads this file:

```
~/.claude/plugins/config/claude-for-legal/product-legal/CLAUDE.md
```

Three things come from that file: the location of the launch tracker, the escalation channel, and the calibration table. According to the plugin's README, the calibration table is built in a first-run interview from ten of the company's past launch reviews and reflects what that company actually blocks and what it waves through. The agent then queries the tracker for tickets whose target date is 30 days out or less.

Each ticket's title and description go through a lightweight version of `is-this-a-problem`, the plugin's fast triage. A ticket is surfaced only if it matches the table's "usually requires work" or "usually blocks" patterns, or if it mentions one of the agent's trigger keywords. The filtered list is posted to the channel.

The agent file sets three limits. Launch-watcher does not run full launch reviews; it flags, and a human reviews. It does not block launches and makes no ticket status changes. It does not ping product managers directly, posting to the legal channel so that counsel can reach out if needed.